`main.py` in the Claude Academy MCP chatbot project, part of the course "Claude with Google Cloud's Vertex AI", should display a chat prompt in the terminal when it is run. With UV, the recommended tool, it is started from the project directory like this:

```bash
uv run main.py
```

Standard Python uses `python main.py` instead. Typing a simple question at the prompt, such as "what's 1+1?", verifies that everything is working correctly.